A game studio's playtest-report agents run on a self-hosted Claude Managed Agents server that now sends model calls to Amazon Bedrock. An engineer keeps rotating the old Claude API key on that server out of habit, and he wonders whether a leftover `ANTHROPIC_BASE_URL` could reroute traffic.

He can drop both worries. The `inference.provider` setting chooses where model calls go, and with any value other than `anthropic`, the server requires no Claude API key. It ignores these three variables:

* `ANTHROPIC_API_KEY`
* `ANTHROPIC_AUTH_TOKEN`
* `ANTHROPIC_BASE_URL`

That covers `bedrock`, `vertex`, `foundry`, and `gateway`, with one exception. If you run a model gateway and tell the server to read the gateway's key from one of those variables, the server does read that variable. The studio uses `bedrock`, so the exception doesn't apply, and the server signs its calls with the studio's AWS credential.